**We trim the `usage` block in our gateway's responses because I thought it was only for billing reports. Does Claude Desktop really need it?**

It does. An LLM gateway for Claude Desktop on 3P (third-party) must return the provider's `usage` object unchanged on every response, including `cache_creation_input_tokens` and `cache_read_input_tokens`.

The session counts the conversation's tokens from the `usage` of the latest response, and that count affects when it compacts, meaning when it sends a summary request for the conversation. With the cache fields missing, the session undercounts, so requests reach the provider's limit before the session compacts. Stop trimming the object and pass it along exactly as the provider sent it.